**tar.gz for a plugin upload?**

*Build outputs `plugin.tar.gz`. OK to send?*

Not as the archive. The Claude Enterprise Plugins API accepts a plugin or version upload as either a set of individual files or one ZIP archive whose name ends in `.zip` or `.plugin`. Repack the build as a ZIP with DEFLATE or STORE compression, without encryption and without symbolic links. Tarballs often carry symlinks, so replace those with real files. The archive may wrap everything in one top-level folder.

Check the contents as well. A file whose name ends in `.zip` cannot be inside the upload, although packaged MCP servers (`.mcpb` and `.dxt`) are allowed. An upload that breaks one of these rules gets a `400`, and nothing is stored.